However many times one person signs in to the same app with Claude (a beta feature), the app never holds more than a single lasting link to that person's account. For sign-ins limited to sign-in scopes, the link is the person's own and is not tied to an organization. Billing links made by organizations are handled separately, as linked customers. The personal link is the sign-in connection, and the Claude Console lists it under the type `individual`.